A catering company's kitchen screen shows an agent costing out a banquet menu line by line. After the building's Wi-Fi hiccups, the screen jumps from the appetizers straight to dessert, and the main courses never appear.

The gap comes from how Claude Managed Agents streams events. The session's Server-Sent Events (SSE) stream at `GET /v1/sessions/{id}/events/stream` has no replay. When the connection drops, whether from an httpx read timeout or a network blip, the new stream carries only events emitted after the reconnect. Whatever the session emitted in between is absent from that stream.

The missing events can be read from the paginated history at `GET /v1/sessions/{id}/events`. On every reconnect, the kitchen app should open the stream, then fetch that history, and merge the two by event ID so that nothing shows up twice.